**How a Claude plugin reaches a product and learns to use it**

A developer who wants a Claude plugin to work with their product has two needs: a path to the product, and guidance so Claude uses that path well. Guidance comes from skills, if the plugin includes any. The path comes from a server the developer builds and hosts, which the plugin locates through its `.mcp.json` file. That hosted piece is the plugin's Model Context Protocol (MCP) server.